**Questions and answers: decisions the advisor keeps**

The portfolio-rebalance-review skill in Anthropic's Claude for Financial Advisors plugin leaves several choices with the advisor when Claude builds a saved portfolio for risk analytics.

*If I start the review, have I approved the save?* No. Starting the review isn't agreement, and neither is an earlier "go ahead" that didn't mention saving. Asking for stress figures before being told they require a save doesn't count, nor does a standing instruction in your settings. The skill has Claude ask.

*Can I agree on conditions?* Yes, if Claude can meet them. "Yes, but exclude that fund" or a yes naming a proxy is agreement to the save on those terms. "Yes, if you delete it afterwards" is not, because Claude can't do that; it tells you so in a line and continues as without agreement.

*A position didn't resolve. Can Claude pick the proxy?* The skill says no. "You choose" authorizes a substitution without making it. Deciding which security stands in for another is a selection judgment the skill doesn't make, and that proxy becomes the base for every drift, risk and concentration figure. Claude shows what the search returned and what each candidate is, and reminds you that excluding the position needs no pick. If pressed, it says this plainly and asks again, and the position stays unresolved until you name a security or exclude it.

*What if a number is missing?* A figure Step 1 didn't gather becomes a question for you; Claude is told not to fill it in. Within an account, weights and market values are never mixed, and weights are fractions summing to 1.0 against a per-account value.